Bea streams her coding sessions and wants viewers to see a running number next to Claude Code's "Thinking" indicator, without losing the indicator itself.

A mod, a plugin whose handlers (hooks) run inside Claude Code, can do it with a `ui.render` hook filtered to the spinner. Her JavaScript hooks module, `hooks/register.js`:

```javascript
let calls = 0

export function register(on) {
  on('tool.call', async ($, e, next) => {
    calls += 1
    $.ui.invalidate('ui.render')
    return next(e)
  })

  on('ui.render', { component: 'Spinner' }, async ($, e, next) => {
    return next({ ...e, props: { ...e.props, suffix: ' · tool calls: ' + calls + '…' } })
  })
}
```

The first hook counts tool calls and requests a redraw. The second runs whenever Claude Code draws the spinner. It passes the event on with a `suffix`, which keeps Claude Code's own spinner and adds text after its word: `Thinking · tool calls: 3…`.